Identical YUV420 video and PCM audio can be obtained from a Zoom meeting by two routes, which differ in the permission they need and the consent dialog that accompanies capture. An app holding local recording permission captures under a "recording" dialog, and that route is called Raw Recording. An app holding live streaming permission captures under a "streaming" dialog, which is Raw Streaming. The Windows Meeting SDK guide in the Zoom plugin for Claude sets out both.